# Briefing: which date controls what in the employment-legal investigation memo

The internal-investigation skill of Anthropic's employment-legal plugin, published in the claude-for-legal GitHub repository, separates the time when something happened from the time when it entered the record. Each entry in the investigation log, `log.yaml`, carries both:

```yaml
date_of_event: "[date the event occurred — not when logged]"
date_logged: "[ISO datetime]"
```

**The chronology follows `date_of_event`.** Appendix A of the memo is auto-generated from log entries sorted on that field and not on `date_logged`. Rows take the format Date | Summary | Source (Entry ID). Its companion, Appendix B, is a summary table drawn from `documents-reviewed.yaml`.

**Updates follow `date_logged`.** When a memo already exists, Claude is told to compare that field with the memo's last-updated date to find what has been added. The resulting report lists new entries, new issues, new conflicts and resolved gaps, and names the factual findings, credibility entries, conclusions and Appendix A entries that need updating. An old email logged after the last draft therefore counts as a new entry, yet sits at its original date in the chronology.

**Policies follow the date of the alleged conduct.** Relevant Policies covers only those in effect at that time that bear on the issues. The version must be cited, and policies adopted after the conduct are not to be cited.

**Two periods are stated near the start.** Background and Scope gives the dates of the alleged conduct separately from the dates the investigation ran, alongside the triggering event, the numbered allegations and anything out of scope with the reason. Methodology dates each interview in a table of witness, role, date and notes, gives volume and date range for the document categories reviewed, lists other sources such as policies and HR records, and records limitations such as sources requested but not obtained.